**Trying several approaches from one conversation state**

Comparing two ways of solving a problem is easier when both attempts start from an identical point in a conversation. The TypeScript Claude Agent SDK addressed this in release 0.1.0 with session forking: an earlier session could be resumed as a branch. The option that 0.1.0 added for this purpose, used when resuming, was `forkSession`.